**Q: Our disk filled up and I have to delete a session volume in self-hosted Claude Managed Agents on Docker Compose, but I'd like to keep what the agent wrote. Copying through a container keeps failing. Is there another route?**

That failure is expected, since copying through a container doesn't work when the disk is full. On Linux, read the volume's files straight from its mount point and write an archive to a different disk. Do it after stopping the session's container and before deleting the volume:

```bash
(umask 077 && sudo tar \
  -C "$(docker volume inspect -f '{{.Mountpoint}}' <volume-name>)" \
  -cf - . > <file-on-another-disk>)
```

Fill in the volume name and a destination file. This step is optional, but deleting the volume is permanent, so check the copy first.